On Claude Platform, server-side fallback takes a request that one model refuses and retries it on another model without leaving the original API call. The feature is in beta, under the header `server-side-fallback-2026-07-01`, on the Claude API and on Claude Models on Google Cloud (Anthropic managed). Streaming affects the timing of the retry: the second model may step in after the first model's text has already reached the client. A single streamed response can therefore contain text from both models. The retry does not guarantee an answer, because the stop reason can still be `refusal`.